**Q: How do I set up a Claude profile?**

Profiles and usernames are in beta on Ultra plans and aren't set up in Claude Mobile, where profiles are unavailable. Go to claude.ai and sign in to the account that should keep the username. Then:

1. Click your initials or name in the lower left corner.
2. Select "Create Claude profile."
3. Check that the email shown is the account you want.
4. Under Username, enter the username you want.
5. Add a name, bio, and links if you'd like.
6. Turn on Public profile if your account can have one and you want it public right away.
7. Read the terms, then agree to them to continue.

Choose carefully, because the username can't be changed or transferred afterward.